An engineer at a language-learning company runs `terraform apply` to update a conversation-practice agent, and the run fails with an error from the API. She suspects a bug and is unsure what to copy from the output or where to send it.

The Anthropic Terraform provider, in beta, reports four details whenever the API returns an error: the error's message, the error's type, the endpoint involved, and the request ID. All of them appear in the provider's error report, so she can read them from the failed run.

Problems go to the provider's GitHub repository, `anthropics/terraform-provider-anthropic`. She opens an issue at https://github.com/anthropics/terraform-provider-anthropic/issues and includes the request ID from the error. If she pastes plan output into the issue, she should check it first, because plans show configured values such as agent system prompts unless they are marked sensitive.